Filtering false positives and already known issues out of an automated pull request review is done with rules that a team can customize. The same tool fits into the CI/CD pipeline that the team already runs and can be tailored to the team's own security policies. These capabilities belong to the security review GitHub action for Claude Code, released by Anthropic on August 6, 2025.